Animation, very small size, and a file format outside JPEG, PNG, GIF, and WebP can each keep a tool's image from reaching Claude in the Messages API. Excessive size or an excessive number of images can have the same effect. These are possible omissions, not guaranteed ones, and they belong to image handling in the beta MCP connector, which delivers images from Model Context Protocol (MCP) tools under the `mcp-client-2026-11-21` header.